An associate at an investment firm keeps typing one-line requests such as "how big is project software?" and wonders what a complete request looks like. For Claude Cowork, the workspace in Claude that runs market sizing, a full prompt names the market, lists the analysis wanted, lists the output formats and demands sources:

```
I need a market sizing analysis for the enterprise project management software space in North America.

Include TAM/SAM/SOM calculations with your methodology, key market drivers and growth projections, competitive landscape overview, and investment implications.

Output as:
- Executive PowerPoint (10-12 slides)
- Excel workbook with detailed calculations
- Markdown source document with all citations

Source all claims.
```

TAM/SAM/SOM is the framework that Claude applies to size the market. The associate can swap in another market and region and keep the rest of the structure, including the final line about sourcing.